A migration checklist for a chatbot or agent leaving Claude Haiku 4.5 for Claude Haiku 5.5 has eight entries:

- Effort levels
- Search
- JSON output with your own tools
- Early stopping in long agent prompts
- Verification on coding tasks
- Mid-turn user messages
- System prompt adherence in chatbots
- Safeguard refusals

Each entry is an area where prompting the newer Haiku model differs from prompting the older one, and all eight are treated in Anthropic's guide "Prompting Claude Haiku 5.5."